An outcome check for LLM calls, whether an eval, a test suite or another check, is what lets a project separate Claude API savings from quality regressions. Where none exists, the cost report says so prominently and the work goes on. Free wins, which lower spend without lowering output quality, can still be proposed safely. Tradeoffs, namely budgets, effort, model choice and multi-model architectures, wait until an eval is available.